# Nested nulls: how many outcomes a cache comparison has

When a request to the Claude API opts in to cache diagnostics, the API compares it with the request behind `previous_message_id` and answers in the `diagnostics` field of the response `Message`. That field has two levels that can each be null, which yields three cases.

In the first, `diagnostics` itself is `null`. Three circumstances lead there: the request left out the `diagnostics` object, it was a first turn with `previous_message_id` set to `null`, or the two requests showed no divergence before the last breakpoint. Only the third is a finding about the prompt.

In the second, the object exists but reads `{"cache_miss_reason": null}`. The comparison was still in progress at the moment the response was serialized, something that can occur when a response begins very quickly. Nothing can be concluded from it, and the following turn is the place to look.

In the third, `cache_miss_reason` holds an object with a `type`. This case splits once more. A type ending in `_changed` marks the first point at which the requests diverged. The types `previous_message_not_found` and `unavailable` report that no comparison was produced.

Python code has to respect both levels, because reaching for `.type` through either null fails:

```python
import anthropic

client = anthropic.Anthropic()

response = client.beta.messages.create(
    model="claude-opus-5-6",
    max_tokens=1024,
    cache_control={"type": "ephemeral"},
    system="You are an AI assistant analyzing a large document. <document>...</document>",
    messages=[{"role": "user", "content": "Summarize section 1."}],
    diagnostics={"previous_message_id": None},
)

if (
    response.diagnostics is not None
    and response.diagnostics.cache_miss_reason is not None
):
    print(response.diagnostics.cache_miss_reason.type)
```

This call prints nothing, since it is a first turn and `response.diagnostics` is `None`.